The cloud admin's reply arrives just as a developer at a sheet-music store is leaving: the AWS setup for Anthropic is done. He considers asking a colleague to finish the link from her own computer.

His next step is in Anthropic's Verification Portal. Once the cloud-side verification setup finishes, click **I've granted access**. From that click onward, the portal saves the linking attempt, so he should click it before closing the tab.

The save has a limit: it exists only in that browser. His colleague's computer won't show the attempt, and neither will a different browser on his own machine. To continue from the saved point, he returns to the same browser, answers the account-use question if the portal asks it, and clicks **Verify**. The same behavior applies when linking a Google Cloud project or an Azure subscription.